**What does the screen-share callback in Zoom's Windows Video SDK give me, and what should I do first inside it?**

`onUserShareStatusChanged` receives three pointers: a share helper, the user, and a share action, which is the object for one share stream. The Zoom plugin's `video-sdk/windows` skill begins with a null check on the share action, returning early if it is missing, and then reads the status:

```cpp
void onUserShareStatusChanged(IZoomVideoSDKShareHelper* pShareHelper,
                               IZoomVideoSDKUser* pUser,
                               IZoomVideoSDKShareAction* pShareAction) {
    if (!pShareAction) return;

    ZoomVideoSDKShareStatus status = pShareAction->getShareStatus();
```

After that, the canvas to subscribe or unsubscribe comes from `pShareAction->getShareCanvas()`. Both the status and the canvas are read from `pShareAction`, not from `pUser`.